The pages that a connector shows during sign-up with Claude (beta) include its login page, its permission screen where the person allows access, any sign-up steps for new accounts, and the optional Continue with Claude page. They won't always open at full desktop size. A small browser window or a phone's browser might be what displays them, so check that each one works at that size.